# Canceling and deleting a Message Batch compared

The Claude API's beta Message Batches API handles Message Batches, which are groups of Message creation requests. Cancel and delete are separate operations in this API, with different HTTP methods and different paths.

| | Cancel | Delete |
|---|---|---|
| Method | `POST` | `DELETE` |
| Path | `/v1/messages/batches/{message_batch_id}/cancel` | `/v1/messages/batches/{message_batch_id}` |
| Action | Cancels the batch | Deletes the batch |

**Timing of a cancellation.** A batch may be canceled at any time before its processing ends. Cancellation is not necessarily final at the moment of the call. After it is initiated, the batch moves into a state named `canceling`, and in that state the system may finish requests that are in progress and cannot be interrupted. Cancellation is finalized afterward.

**Cancellation in the result types.** The processing result for a single request has the type `BetaMessageBatchResult`, which takes one of four forms. `BetaMessageBatchCanceledResult` is one of them, and the other three are `BetaMessageBatchSucceededResult`, `BetaMessageBatchErroredResult` and `BetaMessageBatchExpiredResult`. None of the four is named for deletion.

**Choosing the batch.** Both operations act on one batch, identified by the `{message_batch_id}` part of the path. To see which batches exist, call `GET /v1/messages/batches`. It lists every Message Batch within a Workspace and orders them by creation, with the most recently created first, so a batch that was just submitted appears ahead of older ones.